**`json.dumps(result)` or `str(exc)`: what fills `content`**

In an example Python tool loop on the Claude API, the text returned for a call depends on how it went. A working tool contributes `json.dumps(result)`, its serialized return value, and a failing one contributes `str(exc)`, the exception's message. Either string goes in `content`, alongside `"type": "tool_result"` and `"tool_use_id": block.id`, where `block.id` identifies Claude's `tool_use` request. Structurally, one extra entry distinguishes the error case:

```python
"is_error": True,
```